# Common Misunderstandings About Claude User Profiles

Platforms that build products on Claude sometimes misread what a user profile is. Four mistaken assumptions are corrected here.

**"A profile is registered once and then forgotten."** A user profile assigns an opaque identifier to one of a platform's end customers, and the platform has to use it continually. The ID accompanies every request that the platform makes for that customer.

**"Every human user needs a separate profile."** The unit is the end customer. When the customer is a company, a single profile covers that company. When the customer is an individual person, that person gets the profile. A platform that sells to fifty companies and two hundred individuals would create 250 profiles.

**"Anthropic must be told who the customers are."** Creating and using profiles requires no identifying information about end customers. Each profile receives an opaque ID from Anthropic, and nothing about the customer is contained in it. A firm restriction also governs what may go in: protected health information (PHI) must be kept out of user profiles, since the user profiles API is not a HIPAA-eligible service.

**"A large customer base will exceed the profile quota."** An organization may hold any number of user profiles. The constraint lies in the pace of creation, which is rate limited. A platform that plans to create profiles for a large number of existing customers should contact its account team first.